A PNG image or any other binary item cannot be placed in a `text` string when resource contents are sent over the Model Context Protocol (MCP, version 2026-07-28). Its data is base64-encoded and put in a `blob` field, which makes the object a `BlobResourceContents`. Only items that can really be represented as text belong in the `text` field, and that field is part of the sibling type `TextResourceContents`.

```json
{
  "uri": "file:///example.png",
  "mimeType": "image/png",
  "blob": "iVBORw0KGgoAAAANSUhEUgAAAAEAAAABCAYAAAAfFcSJAAAADUlEQVR42mNk+M9QDwADhgGAWjR9awAAAABJRU5ErkJggg=="
}
```